"We're moving forward" in a customer's email doesn't always mean a deal should advance to closed-won, since it may refer only to an evaluation or to procurement. Advancing automatically would damage the pipeline, and the owner knows things an assistant can't. So when Sarah's Apr 18 email uses the phrase and the deal sits at "Proposal Sent," the right response points to the email, names the stage and says, "I won't change stage without your explicit go-ahead." Anthropic's `crm-autopilot` skill (small-business plugin) sums up its `dealstage` rule as "Surface the evidence, hold the write."